**Which limits apply to design work in Claude?**

The usage limits that cover a user's other work in Claude also cover design work. This arrangement dates from June 17, 2026, when Anthropic wrote in its changelog that the design product "now shares usage limits with the rest of your work in Claude." The product named in that sentence is Claude Design, which was in beta on paid plans at that date.